# Claude Tag and restricted compliance configurations

Claude Tag, which brings Claude into Slack channels and direct messages, retains channel memory and session transcripts. Because of that retention, it isn't available to a Claude organization that has a restricted compliance configuration, such as Zero Data Retention (ZDR). The restriction has no override: no setting lifts it, and the account team handles questions about an organization's compliance configuration.

The block is worded differently depending on where a person meets it. A mention in a channel is answered with "Claude isn't available for organizations with restricted compliance settings." Other Claude Tag actions in that organization produce similar messages, which close with the words "not available for organizations with restricted compliance settings."

A shorter text is used in three places: a DM with Claude, the Claude app's **Home** tab, and Slack's assistant panel. It reads "Claude in Slack is not available for your organization". In the DM and the assistant panel, the message is visible only to the person who triggered it and isn't kept in the conversation. The **Home** tab continues to display it.

A compliance configuration can also show itself in admin settings. An Owner may find that the **Enable Claude Tag in Slack** switch can't be turned on and that hovering over it displays "Your organization's policy doesn't allow changing this setting." That tooltip means a compliance configuration on the organization is blocking Claude Tag. Claude's turned-off reply in Slack says that an admin can turn the feature back on, but in this situation an Owner can't.